The research lab where Andile works has a login service whose operators gave him two HTTPS addresses, one for authorizing users and one for exchanging tokens, with no discovery address. He needs Claude Desktop to sign in there before it fetches settings from the lab's bootstrap server, the HTTPS endpoint that returns each user's configuration.

Claude Desktop's `bootstrapOidc` object offers two ways to locate the provider. One is `issuer`, an HTTPS issuer with OIDC discovery. The other is the pair `authorizationUrl` and `tokenUrl`, the HTTPS authorization and token endpoints, used together when no issuer is set. Andile leaves out `issuer` and sets both:

```json
{"clientId":"YOUR_CLIENT_ID","authorizationUrl":"https://idp.example.com/authorize","tokenUrl":"https://idp.example.com/token","scopes":"YOUR_SCOPES"}
```

The key belongs in the local configuration file or an MDM profile, and an MDM profile takes it as one JSON string.